EV charging operators on Monta sometimes need to investigate a failed, stuck or zero-kWh charge, or work out why a charger has gone offline or is showing an error. For tasks like these, the Monta plugin in the Claude marketplace provides step-by-step workflows. They come from the plugin's skill called `monta-charging-operations`, one of its four skills.